Which URL and key setting does a Claude Platform organization use so that GitHub Actions is a recognized identity provider for Workload Identity Federation? The address is `https://token.actions.githubusercontent.com`, and the signing keys are located by JWKS discovery, written `{"type": "discovery"}`. In Python, both values go to the Admin API method `client.organization.federation.issuers.create`, which creates a federation issuer and requires a token carrying the `org:admin` OAuth scope:

```python
import anthropic

client = anthropic.Anthropic()

issuer = client.organization.federation.issuers.create(
    name="github-actions",
    issuer_url="https://token.actions.githubusercontent.com",
    jwks={"type": "discovery"},
)

print(f"issuer_url: {issuer.issuer_url}")
```